**I assumed the Claude add-in in Office only remembers the names of my attachments, not the files themselves. Is that right?**

No. Claude for M365 stores some files in full in `claude-chat-history`, its on-device chat history database. Images, PDFs, `.pptx` files, and `.potx` files that you attach are kept whole. Every file you attach to the chat is kept if you are in Outlook, in a third-party platform deployment, or have code execution off.

The database also keeps any other file Claude downloads to the device to work with, the files of skills a conversation used, files returned by connectors, and data Claude saves while it works. These files and data can include document content and, in Outlook, email and calendar data from Microsoft Graph.